`betaZodTool` and `betaTool()` both define tools for the Claude TypeScript SDK's beta tool runner, `client.beta.messages.toolRunner`, but they treat input differently at runtime. For a `betaZodTool`, the runner checks each input against the Zod schema and only then invokes `run`. A `betaTool()` tool, described with JSON Schema, is not validated at runtime, so its `run` function has to check the input itself.

```typescript
import { betaZodTool } from "@anthropic-ai/sdk/helpers/beta/zod";
import { z } from "zod";

const getWeather = betaZodTool({
  name: "get_weather",
  description: "Get current weather for a location",
  inputSchema: z.object({ location: z.string() }),
  run: async ({ location }) => `72°F and sunny in ${location}`, // input already validated
});
```